**Locating a cited passage inside a PDF**

A reader who wants to check Claude's claim against the original PDF needs to know where in the file to look. With citations enabled on the document in the Claude API, each citation reports the location of the supporting passage in terms of pages. The beginning of the passage is given in `start_page_number` and its end in `end_page_number`. This page-based form belongs to PDFs, while plain text documents are located by character position.